The Checkout.com plugin in the Claude marketplace lists 12 tools, and their names fall into two groups by prefix. Eight tools begin with `developer-documentation___`, such as `developer-documentation___docs_search`. The other four begin with `payment-actions___`, such as `payment-actions___get_payment_details`. In each name, three underscores separate the prefix from the rest of the identifier. The plugin's listing refers to the integration as the Checkout.com MCP.